**I assumed anything using Claude Mythos for vulnerability work meant getting Cyber Verification Program access first. Do we need that before turning on Claude Security?**

No. Claude Security, the beta vulnerability-scanning feature in Claude.ai for Claude Enterprise accounts, does not require access to the Cyber Verification Program. It runs on Anthropic's full family of models, and Claude Mythos is among them. Your organization still has to meet the feature's own prerequisites, such as an active Claude Enterprise account, seats that include Claude Code, and access to the repositories you want scanned, but Cyber Verification Program access is not on that list.